**I teach seventh grade at a school in Ohio, and a colleague keeps telling me to try Claude for Teachers. I figured I'd be paying for it out of my own pocket, like most of my classroom supplies. Is that right?**

No. Claude for Teachers is available free for verified US K-12 educators. The offer has three conditions: you are an educator at the K-12 level, you are in the United States, and you have been verified. A seventh-grade teacher in Ohio meets the first two, so verification is the condition left for you. As a verified educator, you can use this Anthropic product at no charge to plan differentiated lessons from your class data and to get coaching on your teaching.